A paralegal at a real estate practice has just finished a call with a prospective client who wants help with a property purchase. Several steps stand between that call and the start of work, and she does not want to miss one.

The Referent plugin in the Claude marketplace includes `matter-intake`, a skill that runs new client and new matter intake in Referent. A matter is the individual piece of legal work that the firm takes on for a client. The skill covers a conflicts check, party capture, scope and fee terms, opening the matter, and preparing an engagement letter for the lawyer to sign.

The signature on that letter stays with the lawyer: `matter-intake` prepares the document, and the lawyer signs it. The paralegal runs the intake through Claude, which the plugin connects to the firm's Referent workspace over MCP.